After a rollout, Claude Code refuses to start on several Windows machines at Tomasz's company. He had pointed it at a `.cmd` script that generates company rules, and on Linux a colleague had written a location containing `..` as a shortcut.

Both mistakes break the rules for `policyHelper.path`, the Claude Code managed setting that names the policy helper, an executable that computes managed settings. The value is a string holding an absolute path in normalized form, so `.` and `..` segments are not allowed. On Windows it must also be a drive-letter or UNC path, and it must end in `.exe`.

When the path violates these rules, the helper run fails, and a failed startup run makes Claude Code print the reason and refuse to start. Tomasz needs to ship an `.exe`, while his colleague should write the full location, such as `/usr/local/bin/claude-policy`.